On his second day, a newly hired data engineer installs the plugin his team uses to reach Notion from Claude Code. He has three errands: find the onboarding material, start a page of setup notes, and pull entries from a team database. He needs to know what to type.

After installation, the Notion plugin for Claude Code is used through slash commands, which are commands that begin with a forward slash. Three examples match his errands:

```
/notion-search
/notion-create-page
/notion-query-database
```

`/notion-search` finds content across the workspace, which suits the onboarding material. `/notion-create-page` drafts new documents, such as his setup notes. `/notion-query-database` pulls data from databases. Slash commands are one of two ways to use the plugin; he can also ask Claude directly.